The value `"session_usage"` is what separates the two cost-type enumerations in the beta organization Analytics API on the Claude platform. Costs labeled `"tokens"`, `"web_search"` or `"code_execution"` are valid under both. Only the four-value enumeration, `BetaAnalyticsGroupedCostType`, includes `"session_usage"` as well. The three-value enumeration that stops at code execution, tokens and web search is `BetaAnalyticsCostType`.